Hindi, Indonesian, Japanese and Korean speakers can all see Claude's interface in their own language, as can speakers of English, French, German and Italian. Three regional choices complete the list: Portuguese (Brazilian), Spanish (Latin America) and Spanish (Spain). Together these make up the 11 display languages supported by the Claude applications on web and desktop.